**Ruby SDK: what do I write for a true/false field in the class that describes Claude's JSON?**

Use `Anthropic::Boolean`. In the Claude Ruby SDK, a schema for structured outputs is a class that extends `Anthropic::BaseModel`, and each field is declared with `required`, followed by a symbol for the name and then the type. String fields take Ruby's own `String`.

```ruby
class ContactInfo < Anthropic::BaseModel
  required :name, String
  required :email, String
  required :plan_interest, String
  required :demo_requested, Anthropic::Boolean
end
```

In this class, `demo_requested` is the yes-or-no field and the other three are strings. Passing the class to `client.messages.create` as `output_config: { format: ContactInfo }` makes the SDK derive the JSON schema from these declarations.